**I never enabled web access on self-hosted Claude Managed Agents, only added a domain blocklist. Why can agents use the web tools now?**

Adding the blocklist changed the default. `web_tools.enabled` (`CMA_WEB_TOOLS__ENABLED`) governs whether agents can use the `web_search` and `web_fetch` tools. Its default is `false`, but as soon as you set any other `web_tools` setting, the default becomes `true`.

Your `web_tools.blocked_domains` entry counts, and so would `web_tools.allowed_domains` or `web_tools.max_content_tokens`. If you don't want agents using the web tools, set `web_tools.enabled` to `false` explicitly in the settings file and restart your servers.